# Worked example: a cited answer from a plain text document in C#

A developer wants `claude-opus-5-6` to answer a question from two sentences of text and wants to see which passage supports the answer. With the Anthropic C# SDK, the text becomes a `DocumentBlockParam`. The string goes to the `PlainTextSource` constructor, the document gets a `Title`, and a `CitationsConfigParam` with `Enabled = true` turns citations on for this document. The question is a `TextBlockParam` in the same `List<ContentBlockParam>`.

```csharp
using System;
using System.Collections.Generic;
using Anthropic;
using Anthropic.Models.Messages;

AnthropicClient client = new();

var response = await client.Messages.Create(new MessageCreateParams
{
    Model = "claude-opus-5-6",
    MaxTokens = 1024,
    Messages =
    [
        new UserMessageParam
        {
            Content = new List<ContentBlockParam>
            {
                new DocumentBlockParam
                {
                    Source = new PlainTextSource("The grass is green. The sky is blue."),
                    Title = "My Document",
                    Citations = new CitationsConfigParam { Enabled = true },
                },
                new TextBlockParam { Text = "What color is the grass?" },
            },
        },
    ],
});

foreach (var block in response.Content)
{
    if (!block.TryPickText(out var text)) continue;
    Console.WriteLine(text.Text);

    foreach (var citation in text.Citations ?? [])
    {
        switch (citation.Value)
        {
            case CitationCharLocation c:
                Console.WriteLine($"{c.CitedText} (chars {c.StartCharIndex}-{c.EndCharIndex})");
                break;
        }
    }
}
```

The reading loop does three jobs. `TryPickText` passes over any block that is not text. The `?? []` operator covers text blocks without citations, whose `Citations` property is null. The switch handles `CitationCharLocation`, the type returned for plain text documents, which gives the quoted passage in `CitedText` and its position in `StartCharIndex` and `EndCharIndex`. One case is enough here because the request contains only plain text.